**Q: I've worked in Godot for years, and part of my project uses C# and an add-on. I assume the godot-game-design part of the Godot Game Design plugin is meant for fixing existing projects too, not only for making new games. Is that correct?**

Yes. The description of godot-game-design, a component of the Godot Game Design plugin in the Claude marketplace, covers both. It is meant for use when someone wants a game, a mechanic or a script made with Godot or GDScript. It is also meant for cases where someone asks how to do or fix something in a Godot project, or pastes GDScript or a Godot error. The description extends these uses to cases that involve C# or an add-on, which matches your setup.